**Q: Whose taste is behind the recommendations in J.Crew's Style Advisor, and what styling principles does it follow?**

The taste is J.Crew's own. Style Advisor, the AI stylist on JCrew.com that uses Claude and launched on November 12, 2026, applies the same styling principles a J.Crew stylist would use in a store. For more than 40 years, those stylists have put together complete looks by balancing proportion, color and layering, and by pairing pieces in unexpected ways. Style Advisor brings that expertise online, and its recommendations start from looks the stylists created for the brand's catalog shoots.